"It might do anything, really," is how the maker of a knitting-pattern app describes her planned studio assistant. With so loose a brief, she is unsure whether it should be able to browse.

The recommended starting point in Claude Managed Agents is the prebuilt toolset with both web tools off, written out explicitly rather than left to the API default:

```yaml
type: agent_toolset_20260401
configs: [{name: web_fetch, enabled: false}, {name: web_search, enabled: false}]
```

An open-ended or general-purpose job is not a reason to enable either one. A web tool is set to `enabled: true` only when the job names something that needs it: `web_search` to find pages, `web_fetch` to read a URL. If she later decides that the assistant must read a yarn maker's page from a link she supplies, that names a need for `web_fetch`, and `web_search` stays off.